**The `allow_on_chats_and_sessions` value in List Project Tag Keys**

List Project Tag Keys shows, for each tag, an `allow_on_chats_and_sessions` value (java, php: `allowOnChatsAndSessions`; csharp, go: `AllowOnChatsAndSessions`). When it's `true`, members can add that tag to chats and sessions. The call requires an Enterprise Admin API key that has the `read:project_tags` scope. Chat and session tags are the ones that Claude Platform's usage and cost reports (beta header `analytics-usage-cost-2026-08-24`) include through `claude_apps`.